If an organization wants its people to have Claude in the browser as well as Claude Code, the choice of deployment matters. Going through Microsoft Foundry, Amazon Bedrock, Google Cloud's Agent Platform, Claude Platform on AWS or the Anthropic Console leaves out Claude on the web. Among these deployment options, the one that bundles web access with Claude Code is Claude for Teams/Enterprise.